A controller at a regional distributor spends the first days of every month typing up why spending and revenue shifted, flipping between three spreadsheets to do it. Claude Cowork can take on the first draft of that write-up, known as a variance narrative. Working from the finance team's actuals, it compares them with the prior period and with the budget, then explains what moved and why.

Claude Academy's "Explain a variance" use case files this workflow under Finance and lists it at about 10 minutes. To try it, the controller puts the actuals, prior-period figures, budget and chart of accounts in one folder, points Cowork at that folder, and asks for this month's commentary. The narrative is written back to the same place.